# How to continue a response that stopped at a limit in the Anthropic SDK for Rust

Resumption is a beta feature that continues a response after it stopped at a limit. The Anthropic SDK for Rust gained support for it, along with server timeouts, in version 0.5.0 (2026-12-22). These steps assume that version.

1. **Opt in to the beta.** Send the `resumption-2026-10-08` beta with the request.
2. **Turn the feature on.** Enable `resumption`. The beta value and the setting are both part of the setup.
3. **Decide how long the server may work.** `server_timeout_minutes` sets how long the server works on a request.
4. **Let the client resume for you if you prefer.** Version 0.5.0 added `beta_max_resumes` and `beta_resume_if` to the client, and these resume a turn that stops early.
5. **Update streaming code.** The beta accumulator, used when streaming, began building `incomplete_content` in the same release.
6. **Fix any code that reads `stop_details`.** In the beta types of 0.5.0, `stop_details` became a union, meaning a value that can be one of several types. Code written for earlier versions may read a refusal's fields straight from it. Check the type first and read those fields only when the value is a refusal.

One of the beta `stop_details` types to account for in that check is `schema_enforcement_failed`, which version 0.5.0 also added.